Logs outside a Claude Enterprise organization's key might contain text that a member typed into certain searches, because those searches put the terms in the request URL. One example is the search panel in the side menu of the mobile apps. Separately, specific records can be preserved by Anthropic under its own key in three narrow cases. Both remain true after customer-managed encryption keys (CMEK) are set up.